**SigV4 in place of the API key**

AWS Signature Version 4 (SigV4) signing authenticates Update Agent, the beta Managed Agents endpoint, on Claude Platform on AWS. The direct request to `api.anthropic.com` sends an Anthropic API key:

```bash
-H "Authorization: Bearer $ANTHROPIC_API_KEY"
```

The AWS request leaves that line out and signs with AWS credentials:

```bash
--aws-sigv4 "aws:amz:$AWS_REGION:aws-external-anthropic" \
--user "$AWS_ACCESS_KEY_ID:$AWS_SECRET_ACCESS_KEY" \
-H "x-amz-security-token: $AWS_SESSION_TOKEN"
```